# Questions and answers: runner variables on a pinned Claude Code version

These answers concern the runner in a Claude Code self-hosted environment, which executes cloud sessions on your own hosts and is in public beta on Team and Enterprise plans. Each variable is read from the environment and has no matching flag.

**Our binary is pinned. Can plugins still update?**
Yes. Set `FORCE_AUTOUPDATE_PLUGINS=1`, and plugin marketplaces auto-update despite the pin. The variable is unset by default.

**Can a session stop counting as busy the moment its background task ends?**
No. `SELF_HOSTED_RUNNER_BG_RESULT_GRACE_MS` holds the session as busy until the follow-up turn that reads the result starts, for `30000` milliseconds by default. You can change the length, but `0` or an unusable value returns it to the default. It requires Claude Code v2.1.228 or later.

**How do we keep the renewal refusal message out of sessions?**
On v2.1.319 or later, set `CLAUDE_RUNNER_DISABLE_RENEWAL_WARNING=1`. The runner no longer posts `The server has refused to renew this session's access to the model`, and following a refusal it holds its next request until the next scheduled renewal.

**Which limit releases a resumed session that has nothing to run?**
With `CLAUDE_CODE_DISABLE_BOOT_IDLE_REPORT=1`, the runner applies `--startup-timeout-min` in place of a shorter `--release-idle-session-min` limit. Expect the `ready_idle_sessions` metric to remain at `0` while it is set. The minimum version is v2.1.337.

**Which of these work on a fleet pinned to v2.1.320?**
That version meets the minimums for the background-result hold (v2.1.228) and the renewal warning switch (v2.1.319). It falls short of v2.1.337, so `CLAUDE_CODE_DISABLE_BOOT_IDLE_REPORT` needs an upgrade first.